**Q: Creating a Claude account and it says my phone number was used too many times. What's the cap?**

Three. A single phone number can verify a maximum of three Claude accounts. An error saying that your number is already in use, or that it was used too many times, means three other Claude accounts have already been verified with that same number, so it can't verify a fourth. To continue, either enter a phone number that hasn't been used for verification yet, or log in to one of those three accounts and ask Claude's Support team to unlink the number from it.